`auto` evaluation in Claude Managed Agents (beta) draws your intent from `user.message` events, and that intent can lead the server to allow a tool call that it would otherwise deny. Tool results, fetched webpages, MCP server responses, and messages between session threads are not counted as intent. The server can still read that material as part of the session, and it can influence a later decision. Intent has a ceiling too: certain calls are evaluated as high-risk no matter who asks for them.